Staring at an empty URL field in claude.ai, an Owner at a ski-resort operator has only the internal address of the lift-status server, and that address means nothing outside the company network. The containers that link the server to Anthropic are already running.

They form the stack of an MCP tunnel in Claude Enterprise, and the connector for a private Model Context Protocol (MCP) server gets its URL from three pieces. The tunnel has a tunnel domain. The route to the server has a name, which becomes a subdomain of that domain. The server's path goes at the end.

With tunnel domain `abc123.tunnel.anthropic.com`, route `docs` and path `/mcp`, the result is:

```
https://docs.abc123.tunnel.anthropic.com/mcp
```

The Owner substitutes the resort's own tunnel domain, route name and server path, and adds the connector under **Organization settings > Connectors**. Only Claude can send requests to that domain, so testing happens from Claude.